**Q: My understanding is that an openshell-policy stop still holds if the OpenShell gateway is unreachable when I run it. Correct?**

Yes. In the openshell-policy reference (anthropics/claude-quickstarts), the stop is a ledger entry written first, and it stands even when no gateway can be reached at all. Each later step (emptying the network rules, stopping the sandbox, interrupting the Managed Agents session) is recorded as a `halt` entry. One failed step does not block the others, and nothing retries it; `agentpolicy stop` exits non-zero and names the steps that failed. The exception is a ledger that cannot be written, as on a full disk. The steps still run, but the command says the stop is not recorded, which means the dispatcher would serve those sessions again.